The `expires_in_seconds` value on a Claude Files API upload sets how long the file lives before expiring automatically. Send it as a form field holding an integer between 3,600 (1 hour) and 7,776,000 (90 days); 86,400, for instance, gives one day. You get one chance to set it, at upload, and it cannot be changed later. Every file response then reports `expires_at`, an RFC 3339 timestamp that is `null` when the upload included no expiration.